**Q: Building a cost spreadsheet for the Claude API. Can I treat input and output tokens as roughly the same price?**

No, give them separate columns. On Claude Haiku 5.5, Claude Sonnet 5.5, Claude Opus 5.5, Claude Fable 5.2, and Claude Fable 5.1, an output token (one that Claude generates) costs five times as much as an input token (one that you send). At that ratio, 200 tokens of reply cost the same as 1,000 tokens of prompt at the standard input price. Reply length therefore deserves a line of its own in your estimate, and it is something you can change: an instruction in the prompt asking for a shorter answer cuts cost directly.